**Lifting a spend cap for one period**

A Claude Enterprise member can be exempted from a weekly spend cap while a monthly cap on that member stays in force, because the Claude API resolves every period on its own. The exemption is an explicit no-limit override tied to a single scope and period. It is not available for the `organization` and `workspace` limits of Claude Console, which always have an amount. To create the override, call the beta Set Spend Limit method, `POST /v1/organizations/spend_limits`, with `amount` set to `null`.

```json
{
  "amount": null,
  "scope": {"type": "user", "user_id": "user_01WxYzAbCdEfGhJkMnPqRsTu"},
  "period": "weekly"
}
```